A ski-resort concierge bot notices guests closing the app to ride a lift. Its developer's trick is to resend the identical last request, this time asking for an hour of storage, hoping to upgrade what is already saved.

The trick does not work on the Claude API. Prompt caching stores a repeated prompt prefix for either 5 minutes or 1 hour. In Anthropic's October 21, 2026 tests on Claude Fable 5.1, Claude Opus 5.5, Claude Sonnet 5.5 and Claude Haiku 5.5 (Messages API, no tools), a 1-hour request that added nothing read the existing 5-minute entries, 31 of 31 times, without extending them. The same request 8 minutes later read nothing, 12 of 12 times.

Adding a turn to that request triggers a full rewrite at the 1-hour price. For guests who vanish regularly, use the 1-hour duration from the conversation's first request.